A tool's JSON schema, in Claude Academy's "Claude with Amazon Bedrock" course, defines the parameters that a tool function expects and the types of those parameters. Every Python function offered to Claude in the course's reminder project has a corresponding schema. The function `set_reminder` pairs with `set_reminder_schema`, `add_duration_to_datetime` pairs with `add_duration_to_datetime_schema`, and `get_current_datetime` pairs with `get_current_datetime_schema`. For the first two, both the function and its schema are provided ready-made in the notebook.